The grader is the second party in a Claude Managed Agents (beta) outcome, a goal defined by a rubric of criteria. It runs in its own context window, independent of the agent that produces the artifact. Every iteration is scored by the grader against the rubric, and the gaps it finds are passed to the agent criterion by criterion. The working agent is therefore not the judge of its own output.